Magnific's agent setup before Claude finished only 18% of multi-step tasks fully end to end, according to the AI creative platform's own evaluations. Studios lost time and credits as a result and fell back on chaining tools by hand. Hand-written guardrails and retries made every addition to the agent more expensive and did not fix the failure. Until that gap closed, Magnific couldn't confidently offer end-to-end agentic work to enterprise customers.